A background job sometimes emits one more log line after the application has told Claude that the job is over. With async tools in the Claude Messages API, that extra output can't be attached to the same call, since the call took its running result and its final result and is now closed to further results. Remove the extra block, and bear in mind that Claude won't see what it held. A later tool call, such as one to a status-reporting tool, can carry the output. Sending the block anyway returns the 400 `was sent after the call ended`.